An open-source maintainer on a Mac asks Claude Code to list pull requests with `gh`. The command fails with a certificate error, though `gh` works in her own terminal.

On macOS, Claude Code's Bash sandboxing, which restricts Claude's shell commands, blocks access by default to the system service that verifies TLS certificates. Programs such as `gh`, `gcloud`, and `terraform` can fail TLS verification as a result. She adds a pattern to the `sandbox.excludedCommands` list so that the program runs unsandboxed:

```json
["gh *"]
```

Matching commands can run with the same access to files and hosts that she has, which is a reason to keep patterns narrow. People who use a custom TLS proxy and certificate authority can look at the `sandbox.enableWeakerNetworkIsolation` setting, but that setting can let data leave through the certificate service.